**Case file: two deleted rules, one named credential**

An administrator at a Claude Enterprise organization found two `ccr_agent_proxy_rule_deleted` events in the Activity Feed and wanted to know what each had removed from Claude Tag. The organization uses the Claude Tag API, which is in beta.

**Reading the name.** Claude Tag event names begin with `ccr_agent_`, where an agent is a Slack channel or workspace and a proxy profile is a Bundle. A proxy rule is either a domain entry or the hosts and paths that get a Bundle credential, so the name alone didn't say which kind was gone.

**First event.** Its actor was an `api_actor` with the `apikey_` ID of the team's Enterprise Admin API key, which is how events from the Claude Tag API identify their actor. A credential deleted with the API puts its `id` in `cascade_trigger_credential_id`, and the field was filled. The same value appeared in `credential_id` on a `ccr_agent_proxy_credential_deleted` event, which confirmed the match.

**Second event.** It held no credential ID, so the administrator worked backward:

1. She searched for the `ccr_agent_proxy_rule_created` event with the same `rule_id`. The feed had recorded one, which this method requires.
2. Its `injected_credential_id` was set, so the rule belonged to a credential. Call that ID *A*. An unset field would have meant a domain entry.
3. She looked for a later `ccr_agent_proxy_credential_rotated` event with *A* in `previous_credential_id`. One existed, recorded when someone replaced the secret outside the API.
4. That event's `credential_id`, *B*, was the credential's new `id`.

**Finding.** The first rule belonged to the credential named directly in the event. The second belonged to the credential created as *A* and later known as *B*.